A developer building a nightly invoice-matching job already has a signed identity token from the identity provider that runs her infrastructure. She wants the job to trade that token for Claude API access instead of carrying a long-lived key, and she has started sketching her own exchange service.

Workload Identity Federation (WIF) on Claude Platform already provides that trade. The workload sends the OIDC JWT issued by its identity provider to `POST /v1/oauth/token` and receives a short-lived Anthropic token. The request has a JSON body and uses the `jwt-bearer` grant defined in RFC 7523.

She does not need to assemble the request by hand, because the Anthropic SDK builds it from environment variables. She sets `ANTHROPIC_FEDERATION_RULE_ID`, `ANTHROPIC_ORGANIZATION_ID`, and either `ANTHROPIC_IDENTITY_TOKEN_FILE` or `ANTHROPIC_IDENTITY_TOKEN`, and the SDK performs the exchange with no constructor arguments.